Before any user message arrives, Claude needs to know which Agent Skills (reusable packages of instructions and resources) it has, without reading all of their content. A brief line per Skill, added after the agent's core system prompt, meets that need. One such line is `pdf-processing - Extract text and tables from PDF files, fill forms, merge documents. Use when working with PDF files or when the user mentions PDFs, forms, or document extraction.` That line is the Skill's metadata: the `name` and `description` fields from the YAML frontmatter of its `SKILL.md` file.